**How to get faster responses from Claude Haiku 5.5**

Suppose a ticket router on the Claude API calls `claude-haiku-5-5` and should answer sooner. Actual latency depends on prompt length, output length, and thinking effort. The steps below cover the levers for faster responses, followed by one check on the request itself.

1. **Confirm the model choice.** Picking a suitable model is the first lever. Claude Haiku 5.5 has the comparative latency rating Fastest in the current lineup, ahead of Claude Sonnet 5.6 (Fast) and Claude Opus 5.6 and Claude Fable 5.2 (both Moderate).
2. **Choose an effort level.** Claude Haiku 5.5 uses adaptive thinking, a mode in which the model itself decides when to think and how much. It is enabled by default, so a request does not need to turn it on. The `effort` parameter steers how deep that thinking goes, and its default on the Claude API is `medium`. Select the level that suits the routing task.
3. **Shape the prompt.** Because both the length of the prompt and the length of the output affect latency, review what the prompt contains and how much text it asks for.
4. **Stream the output.** Streaming is another of the techniques for faster responses, alongside model choice, effort level, and prompt shaping.
5. **Check the request for sampling parameters.** Leave `temperature`, `top_p`, and `top_k` out of every Claude Haiku 5.5 request. If the router's shared request builder adds any of the three, remove them for this model while you are editing the call.